A nurse coming off a night shift in Seoul wants to see which songs are charting, get a few suggestions suited to her own taste, and start one playing without hopping between screens. The Melon plugin, listed in the Claude marketplace, is meant for this. Its tagline reads "Browse music charts & your personalized music picks." With it, a user can explore a variety of Melon charts, receive personalized music recommendations and discover their listening habits, all in one place, and can play songs directly in the Melon app. To set it up, she opens the listing at claude.com/marketplace/plugins/melon and selects "Add to Claude." One condition applies: according to the listing, the service is currently available in Korean only.